**Surviving a crash in the middle of a token refresh**

A process can die after sending a customer's refresh token but before storing the answer. In Claude Platform Linked billing, a Claude Platform OAuth beta feature, resending that token later can end the customer's link. Anthropic's Python sample guards against this by marking the stored record first and sending second. After a restart, `refresh_connection()` finds the mark and raises `RefreshOnHoldError`, keeping the token unsent; the check comes before `force` is considered, so `force=True` doesn't get past it. The mark is the pair of fields `on_hold=True` and `hold_reason="lost"`.

```python
from dataclasses import replace

# tokens: the stored record; save_tokens: your secret store write
save_tokens(connection_id, replace(tokens, on_hold=True, hold_reason="lost"))
# only after this save does the refresh request go out
```